A retired teacher wants help sorting years of Outlook.com mail and OneDrive documents, but worries that something could be deleted or sent before she has looked at it.

Claude's Microsoft 365 connector treats reading and changing differently. With a personal Microsoft account, available on Free, Pro, Max and Ultra plans, searching and reading run without asking. In chat, Claude asks before it sends, creates, changes, moves or deletes anything.

That confirmation holds outside two modes, "Automatically approve" and "Skip all approvals." In "Automatically approve" mode, actions can run without asking unless an automated check flags them as risky or an organization requires approval, and the check can miss risky actions. She can use Manual to approve actions herself.

Each tool can also be changed separately: she clicks "Microsoft 365" and adjusts it under Tool permissions, for example turning off a tool she doesn't want used.